Mei planned to clear out her transcript database every week, reasoning that each container kept its own copy on disk anyway. Her customer support agent runs on the Claude Agent SDK with a `SessionStore`, an adapter that sends session transcripts to durable storage.

The reasoning fails for resumed sessions. `SessionStore` mirrors local disk and does not replace it: the `claude` subprocess writes locally first, and the SDK forwards a copy of each batch to the store. What happens to the local file depends on how the run began. For a fresh session, the local transcript remains after the run finishes. For a run resumed from the store, the local copy is deleted at the end, leaving the store as the only durable copy.

Many of Mei's tickets span several visits and are resumed from the store, so deleting those database rows would remove their only lasting transcript.